**`next_page` and `has_more` in Get Cost Report**

`next_page` is the opaque cursor that the Claude API's legacy `GET /v1/organizations/cost_report` returns for pagination. When `has_more` is `true`, it holds a token:

```json
"has_more": true,
"next_page": "page_MjAyNS0wNS0xNFQwMDowMDowMFo="
```

The client passes that token as the `page` query parameter in its next request to `/v1/organizations/cost_report`. Once `has_more` is `false`, `next_page` is `null`. Get Cost Report is part of the legacy Usage and Cost API, and new integrations should use `GET /v1/organizations/analytics/cost`.